The Claude Agent SDK provides the agent loop and tool execution, and these run in a process that the developer operates. This places it in the middle of the three paths for building with Claude. The Messages API gives more control, since the developer writes the loop there, while Claude Managed Agents offloads more, since Anthropic hosts the runtime.